A student teacher wants a short list of sentence openings at the top of a worksheet for students working below proficiency level. She is unsure how to introduce the list without implying that it is only for children who are struggling.

The `k12-lesson-differentiation` skill in Anthropic's `anthropics/k12-teacher-skills` GitHub repository gives exact wording. The skill adapts an existing lesson into below, at and above versions, and its output contract says that sentence supports at the top of a below-tier document are introduced universally. The line to print is "You can use these sentence supports:" and the line to avoid is "Use these if you get stuck."

The rule comes under "asset framing", which requires that student-facing language not signal reduced expectations and that supports appear as natural task design. The first wording offers the list to anyone holding the page, while the second ties it to having difficulty.